A consultant uses the MCP Inspector on two projects and has been copying sign-in files in and out of a folder whenever he switches between them.

The `MCP_STORAGE_DIR` environment variable replaces the copying. It sets the storage directory, relocating both the OAuth state file (`<dir>/oauth.json`) and the secrets file (`<dir>/secrets.json`). The web, CLI and TUI clients read it, and so does `mcpdo`, the experimental connection client.

```bash
MCP_STORAGE_DIR="$HOME/project-a/inspector" mcp-inspector --tui
```

To move only the OAuth state file, he sets `MCP_INSPECTOR_OAUTH_STATE_PATH` to a file path. This per-file override takes precedence over `MCP_STORAGE_DIR` when both are set. It is read by the CLI, TUI and `mcpdo` only, so for the web client `MCP_STORAGE_DIR` is the one of the two that applies.